Names such as `WS-TEMP-AMT-X`, or methods that copy COBOL paragraphs one for one, are what Anthropic's Code Modernization plugin tells Claude to avoid in rewritten code. The standard is what a senior target-stack engineer would produce given only the specification, relying on idioms like proper error types, injection, streams and records. Configuration, API surface, service logic and domain model all go under `modernized/$system/$module/src/main/`, and every class carries a brief comment with the rule IDs it implements. These directions make up Step 2 of the `modernize-transform` command.